**Q: I manage Claude Code settings for our company, and our plugin marketplaces are spread over many repos in one GitHub org. Do I have to list every repo by hand?**

Not since Claude Code 2.1.223. That release added owner wildcard entries, written in the form `"owner/*"`, to two managed settings: `strictKnownMarketplaces` and `blockedMarketplaces`. One wildcard entry covers all of the marketplace repos under a GitHub org, with the org's name in the owner position. The wildcard works in both directions, so an administrator can use it to allow every marketplace repo that an org owns or to block all of them at once.